`plain-language-letters` is a deprecated skill in the legal-clinic plugin, titled Claude for Law School Clinics, in Anthropic's claude-for-legal GitHub repository. During the plugin's v2 rebuild it was split into two more focused skills, and its file at `legal-clinic/skills/plain-language-letters/SKILL.md` is kept only as a redirect for migration. Its frontmatter marks it as not invocable by users:

```yaml
name: plain-language-letters
user-invocable: false
```